**`idp_connection_ids` on `org_domain_sso_enforcement_updated`**

`idp_connection_ids` is an optional array of strings on the Claude Compliance API activity `org_domain_sso_enforcement_updated`, which records a change to a verified domain's single sign-on requirement. It lists the identity provider connections that the domain routes to at the time of the change, ordered as they were added to the domain. The array is empty if the domain routes to none. An excerpt from a `GET /v1/compliance/activities` result, with the ID shortened:

```json
{
  "type": "org_domain_sso_enforcement_updated",
  "idp_connection_ids": ["idpc_01Ab..."]
}
```